**I'm curious about the reasoning here. Anthropic has Claude Security, so why does it also work with outside firms on Claude Opus for cyber defense?**

Anthropic's stated reason, given in its May 21, 2026 article on Opus cybersecurity partners, was that the fastest path to adoption looks different for every team. Some security teams may use Claude directly. Others may reach it through a platform they already run, and others through a services partner who knows their environment. Behind this sat a broader argument: AI is changing how quickly security vulnerabilities are found and exploited, and Anthropic held that the clearest response is for security teams to put highly capable models to work on their own defenses.